**Is there a length limit on the label I give an external key?**

*We like long, descriptive names for our keys. How long can one be, and would an empty string do to blank it out?*

The label is the `display_name` body parameter of the Claude API's Update External Key endpoint (`POST /v1/organizations/external_keys/{external_key_id}`). It is a human-friendly display name, and its type is a string of 1 to 255 characters, or null. An empty string falls below the minimum length of 1, and anything past 255 characters exceeds the maximum. A value such as `prod-us-key` fits. This parameter is optional and always editable, including after workspaces reference the config.